The implementation plan is a pre-implementation pattern in Thariq Shihipar's "A field guide to Claude Fable 5: Finding your unknowns" (July 6, 2026). Shihipar, of Anthropic, says that when he thinks he is ready to implement, he tends to ask Claude to put together a plan for him to review. It concentrates on whatever is most likely to change, such as data models, type interfaces or UX flows, so that Claude can surface things he might actually need to alter.